**Trying OAuth2 while keeping the JWT thread**

A developer whose Claude Agent SDK agent has been working toward JWT for an auth module may want to see an OAuth2 design as well, yet keep the JWT-focused conversation intact. Plain resume would add the OAuth2 discussion to that same conversation history. The feature that fits is forking: the OAuth2 prompt goes to a new session copied from the existing one, and the JWT work carries on in the untouched original under its own session ID.